Student experience level, caseload and the professor's existing way of supervising are the three things that decide whether a law school clinic should adopt a formal review workflow. Clinics differ on it. One kind prefers a gate: student drafts, professor reviews, output releases. Another kind considers a queue too prescriptive and relies on case rounds and one-on-one meetings. This view, which leaves the matter as an open question for clinic adoption, comes from the `supervisor-review-queue` skill in Anthropic's Claude for Law School Clinics (`legal-clinic`) plugin.